The cowork-plugin-management plugin is one of the 11 plugins Anthropic open-sourced in the GitHub repository anthropics/knowledge-work-plugins. It creates new plugins or customizes existing ones for an organization's specific tools and workflows. Unlike the other ten plugins in the repository's table, it has no connectors to external tools listed.